The Security Token Service audit log entry records the token exchange for a Claude Tag Google Cloud identity connection, the step where Claude's short-lived identity token is traded at your workload identity pool. When Google refuses the exchange, this entry can show the reason, which Claude's own error message doesn't include. Google doesn't log every refused exchange, so the absence of an entry doesn't prove that no token was sent. The entry depends on Data Access audit logs for the Security Token Service API, which are off by default.